To add a second MCP tunnel stack in Claude Enterprise without putting the first at risk, give the newcomer a distinct name. Picture a stack that is already running as `mcp-tunnel`. Installing again under that name can replace it, so the existing install should be left alone. A name along the lines of `mcp-tunnel-3` suits the additional install.